**Q: `poll_status` is null on my Claude API federation issuer. Broken?**

Not necessarily. On the beta `BetaFederationIssuer` object, which describes an OIDC provider trusted for workload identity federation, `poll_status` shows the live state of Anthropic's polling of the issuer's JWKS (its signing key set). It is populated both when you retrieve a single issuer and in list responses, and that includes archived issuers.

Null is typical in three situations. The issuer may use inline keys (`jwks.type` of `inline`), in which case there is no polling. Poll status may be temporarily unavailable. Or polling may not have started yet. To see whether Anthropic paused polling after repeated fetch failures, check `jwks_polling_disabled_at`.